**Claude Duet from research preview to webinar: a timeline**

**First stage: the research preview.** Claude Duet, Anthropic's app in which Claude acts as a proactive agent for work, had a research preview. Anthropic uses that preview as the point of comparison when it describes how the app has developed.

**Second stage: changes after the preview.** According to Anthropic, Claude Duet has since gained better follow-through, smarter check-ins and suggested tasks, and deeper integration across Claude products. The company credits its best models for knowledge work with powering the latest capabilities that it added in this period.

**Third stage: the live session set for Dec 17, 2026.** Anthropic scheduled a webinar, "Meet Claude Duet: Your Proactive Agent for Work," for that date, running from 11:00 AM to 12:00 PM PT. The people who built Claude Duet were to lead it and to show the capabilities added since the research preview. One planned topic was what a day with the app looks like, which takes in a morning brief, a Tasks tab and one continuous message thread. Another was the app's evolution since the preview. Live Q&A was planned as the final part of the session.